**Reporting a CPU that can't run Claude Code**

Someone whose processor makes Claude Code print `Illegal instruction` has no workaround available for the native binary, and alternative install methods download that same binary. What remains is to follow the problem's status and to report the hardware involved. Include the CPU model when reporting: `sysctl -n machdep.cpu.brand_string` prints it on macOS, and `grep -m1 "model name" /proc/cpuinfo` prints it on Linux. The place to watch for status is https://github.com/anthropics/claude-code/issues/50384, issue #50384.